**Q: Schema for keeping each customer's Zoom credentials in a Marketplace app?**

The Marketplace Publishing & ISV Guide in the partner-built Zoom plugin for Claude (`anthropics/knowledge-work-plugins`) gives an example table, `zoom_installations`, for a multi-tenant app, one that serves many customer accounts. It stores per-customer OAuth tokens and settings:

```sql
CREATE TABLE zoom_installations (
    id SERIAL PRIMARY KEY,
    account_id VARCHAR(255) UNIQUE NOT NULL,
    access_token TEXT NOT NULL,
    refresh_token TEXT NOT NULL,
    token_expires_at TIMESTAMP NOT NULL,
    installed_at TIMESTAMP DEFAULT NOW(),
    settings JSONB DEFAULT '{}'
);

CREATE INDEX idx_zoom_account ON zoom_installations(account_id);
```

Because `account_id` is unique, each customer account gets one row. That row holds the access token, the refresh token and the token expiry. `installed_at` defaults to `NOW()`, `settings` is a JSONB column for the customer's settings, and a separate index covers `account_id`.